**What happens to reasoning after the response that produced it**

Consider an agent on the Claude API that reasons about a product's stock level, calls a tool, and is then sent the result. The reasoning in that first response was counted once already, as a portion of the response's output total. On the next request it travels back in the conversation history and arrives as input, as it does on the requests that follow. A token estimate for a multi-request agent therefore has to cover both directions for the same content, the thinking tokens.